**Q: New to Claude Cowork. I have our brand guide, a legal sheet and a few hundred exported images. How do I set things up so Claude checks the images?**

Keep everything in one folder: the brand-guidelines PDF, the legal sheet, and the asset exports as PNG or JPEG files. Then point a Claude Cowork project at that folder. That project is the required context for the audit. When you ask for the check, Claude first reads the guide and the legal sheet, then goes through every asset in the folder and compares it against them, looking for problems such as off-brand colors, outdated logos and missing legal copy. Claude Opus 5.5 suits this job because its high-resolution vision reads small text in the guide and matches it across hundreds of images.